The consistency sweep is a revision rule in Anthropic's `k12-lesson-plan-creation` skill. It applies after any change to a lesson's context, numbers or task. Claude is told to re-read every document and update every sentence that still mentions the old context, names or numbers. When the sweep is finished, no document may reference the replaced content anywhere. The skill identifies stale prose as the most common consistency failure.